**`sslmode=require` for PostgreSQL clients in Cowork**

`sslmode=require` is the setting that keeps a PostgreSQL client, such as `psql`, from connecting without encryption in a Cowork task. It matters starting January 4, 2027. From that date, Cowork shell commands might not connect to servers that support only finite field Diffie-Hellman key exchange or DSA keys, but PostgreSQL clients might connect to those servers unencrypted instead. A stricter value also prevents this.

```text
sslmode=require
```